**Q: How does instrument-data-to-allotrope decide which parser to use?**

It works through three tiers. The skill, part of the bio-research plugin in Anthropic's knowledge-work-plugins repository, turns lab instrument files into Allotrope Simple Model (ASM) output, and its detection and parsing strategy runs as follows:

1. Tier 1 is native parsing with the allotropy Python library. This is the preferred route, and the skill says to always try it first.
2. Tier 2 is a flexible fallback parser, used only if allotropy doesn't support the instrument.
3. Tier 3 is PDF extraction, meant for files that are available only as PDFs.